**Q: Canopy bundle budget: 500KB gzipped, charts not counted?**

Correct. The technical-quality criteria in the Canopy build plan, a spec for a JIRA-like app in Anthropic's archived anthropics/riv2025-long-horizon-coding-agent-demo repository, read "Build output under 500KB gzipped (excluding charts)."

Size is one item among several. The plan also wants a clean, modular React component architecture and efficient DynamoDB queries with proper GSI design, where a GSI is a global secondary index that lets the table be queried by other keys. The app must have no memory leaks during extended use, handle errors consistently, and show loading states for all async operations. Optimistic UI updates, which change the screen before the server confirms, are expected "where appropriate" and are not required everywhere.